Once a new end customer matches Anthropic's eligibility list, a platform needs a `uprof_` ID to send on that customer's requests. A single Python SDK call produces it and records eligibility, given two inputs: the list's `elst_` ID and the ID of the platform's default workspace. This path is for Enterprise Frontier Safeguards (EFS, beta) customers on Claude Models on Google Cloud (Google managed) who use the platform's product and bucket; other cases onboard differently. The method is `client.beta.user_profiles.create`, with the beta `platform-efs-attestation-2026-11-05`.

```python
workspace_id = "wrkspc_01JwQvzr7rXLA5AGx3HKfFUJ"
client = anthropic.Anthropic()

profile = client.beta.user_profiles.create(
    name="Example Co",
    workspace_id=workspace_id,
    policy_attestations={
        "efs_edc_20261119": {
            "type": "list",
            "eligibility_list_id": "elst_011CZkZEw1jJdr7oATSiWoB2",
        },
    },
    betas=["platform-efs-attestation-2026-11-05"],
)

print(profile.id)  # starts with uprof_
```